Early, open-ended exploration and building a finished agent call for different tools in the workflow laid out in "Product development in the agentic era." While a problem is still murky and an ongoing conversation helps, author Jess Yan does her research and discovery in Claude and Claude Cowork. Writing and shipping a custom agent comes later, after the job to be done is clearer, and for that step she turns to Claude Code and builds on Claude Managed Agents, the product she manages.